**Questions and answers: Looker, LookML and Claude's plugin marketplace**

*Does the Claude plugin marketplace have a plugin for Looker?*
Yes. The marketplace on claude.com lists one, and it is simply called Looker.

*What does the Looker plugin let a user do?*
According to its listing, a user can connect to Looker through the plugin and then interact with their data.

*Where does LookML come in?*
LookML is what the listing names as the way of working with that data. The full description reads, "Connect to Looker and interact with your data using LookML." Looker is therefore the thing a user connects to, while LookML is what the user relies on when interacting with the data.

*Is the plugin marked as verified?*
It is. The marketplace entry for Looker displays the mark "Anthropic verified".

*How many installs has the Looker plugin had?*
The listing showed 365 installs at the time it was captured.

*What is the address of the listing?*
Someone looking for a LookML-based way to reach their Looker data can find the Anthropic verified plugin at https://claude.com/marketplace/plugins/looker.